# Decision guide: starting a Claude Managed Agents session with a message or an outcome

A new Managed Agents session is set to work by an event. With the TypeScript SDK you send it through the beta method `client.beta.sessions.events.send`, and there are two kickoff events to pick from.

**Is the job one deliverable that can be checked?** An artifact, a report or a pull request fits this description. Start with `user.define_outcome`, which is the default for such jobs. You supply a rubric, meaning the criteria that the result must meet. The harness scores every iteration against it, and the agent keeps revising until the work passes.

```typescript
await client.beta.sessions.events.send(session.id, {
  events: [
    {
      type: "user.define_outcome",
      description: "Write a competitor-pricing report as report.md",
      rubric: {
        type: "text",
        content: "- Output is a single `report.md` in /mnt/session/outputs/",
      },
      max_iterations: 5,
    },
  ],
});
```

You can leave `max_iterations` out, in which case it is 3. The highest value allowed is 20.

**Is it an instruction with no rubric to grade against?** Send a `user.message` event whose `content` holds text blocks.

```typescript
await client.beta.sessions.events.send(session.id, {
  events: [
    {
      type: "user.message",
      content: [{ type: "text", text: "Review the auth module" }],
    },
  ],
});
```

**Should you send both?** No. The kickoff is one event type or the other. If you chose an outcome, state the task in its `description` field and the acceptance criteria in its `rubric`, and do not add a `user.message` to the kickoff.